If a service account already belongs to a workspace and that membership should come under Terraform management, identify it by joining two IDs with a slash: the workspace ID first and the service account ID second. Passing that combined ID to `terraform import` loads the membership into the public beta Anthropic Terraform provider's `anthropic_workspace_service_account` resource.

```shell
terraform import anthropic_workspace_service_account.example_workspace_service_account '<workspace_id>/<service_account_id>'
```